**CLAUDE.md files in the Claude Agent SDK**

CLAUDE.md files give Claude persistent project context and instructions. The Claude Agent SDK reads them when the matching setting source is enabled and injects their content into the conversation, leaving the system prompt untouched. As a result they work with any system prompt configuration: the minimal default, the `claude_code` preset that carries Claude Code's CLI prompt, or a custom string written by the developer.